Moving from a flagged bug to a reviewable fix in a single flow takes two agents in one integration that Anthropic described: a debugging agent, and a Claude-powered agent that writes the patch and opens the pull request. Built on Claude Managed Agents, the integration shipped in weeks instead of months, Anthropic said. The debugging agent is Seer, and the company behind it is Sentry.